An insurance quoting tool keeps Anthropic data in its own storage buckets and runs a homemade script to guess whether those buckets are still healthy. Its developer wants a notification about buckets only, with nothing else mixed in.

Organization webhooks, in beta on the Claude API, let each endpoint URL choose. An endpoint receives the event types listed in its `enabled_events`, set when the endpoint is created or updated. The groups include:

- **Customer-owned storage events:** a bucket fails Anthropic's daily check, or passes it again.
- **Encryption key events:** the organization's key management service (KMS) keeps refusing a customer-managed encryption key, or the key works again.
- **User profile events:** a restriction or ban on a user profile starts or ends. Delivery isn't live, and Anthropic doesn't send these.

Listing only the storage event types gives this developer the narrow feed. An organization with only customer-owned storage requests access from its Anthropic account team.